An answer key for a Claude-powered music-theory tutor wrongly rejected F-sharp wherever it expected G-flat. The developer patches the grader after four tuning rounds and figures he will simply use it from round five onward, leaving the earlier scores alone.

That would compare versions scored under different rules. In the `/claude-api hillclimb` workflow, where each round produces a variant of the app measured against a fixed eval, a mid-loop grader fix is followed by re-grading *every* variant in place. The re-grade works from the outputs already stored. Before the old grades are overwritten, they are compared with the new ones on two questions: how many cases moved, and whether the variant ranking changed. Those answers decide whether the loop can keep going or whether earlier rounds were tuned to the wrong signal.